Noor's real estate agency uses a Claude agent to turn property notes into short promotional videos. Sometimes a price banner or a room caption she asked for never shows up, and nobody notices until the clip is online.

Her developer can let Claude look at its own output through system prompt instructions. FFmpeg, a tool this kind of agent can use to generate the video, can also extract screenshots from it at regular intervals, and Claude can inspect those frames visually. A second instruction has Claude compare what it made with what was originally asked for:

```text
Use FFmpeg to extract screenshots from the video at regular
intervals to visually inspect the output.
Compare the generated content against the original requirements.
```

With these steps, Claude checks that visual elements such as Noor's banner appear as expected.